**Got a copy-paste starting point for the points Claude should cover in a sublease? I'm working in Python.**

A plain list of strings works. Each string names a topic and puts the specifics in parentheses:

```python
details_to_extract = [
    "Parties involved (sublessor, sublessee, and original lessor)",
    "Property details (address, description, and permitted use)",
    "Term and rent (start date, end date, monthly rent, and security deposit)",
    "Responsibilities (utilities, maintenance, and repairs)",
    "Consent and notices (landlord's consent, and notice requirements)",
    "Special provisions (furniture, parking, and subletting restrictions)",
]
```

The six items are an example of key points for a sublease agreement. They exist because a legal document has no single correct summary, and Claude can find it hard to choose details without clear direction. Identify the points that matter for your own documents in the same way.